**The only way to push more input through the Claude API is a higher tier, isn't it?**

Prompt caching raises throughput with no change to your limits. The default input tokens per minute (ITPM) limit ignores tokens read from the cache. Take a 2,000,000 ITPM limit and an 80 percent cache hit rate: you could process 10,000,000 total input tokens per minute, made up of 2M uncached and 8M cached.

Good candidates are whatever repeats between requests: system instructions and prompts, large context documents, tool definitions and conversation history. Tokens written to the cache still count toward ITPM. Cached reads aren't free either; they're billed at the cache read rate, a fraction of the base input price.